**`AnthropicBedrock()` and `AsyncAnthropicBedrock()` in the `anthropic` Python SDK 1.x**

`AnthropicBedrock()` and `AsyncAnthropicBedrock()`, the SDK's Bedrock clients, raise `ValueError` at construction in the `anthropic` Python SDK 1.x when no region is configured. On 0.x they warned and fell back to `us-east-1`. The region resolves from `aws_region=`, then `AWS_REGION` / `AWS_DEFAULT_REGION`, then the region configured for the boto3 session or `aws_profile`. Streaming also changed: unknown event types are skipped, so the `amazon-bedrock-invocationMetrics` frame no longer reaches code that consumed it.

```python
# use the region that the deployment actually runs in
client = AnthropicBedrock(aws_region="us-east-1")
```